The travel example in the open-source Claude for commerce blueprint gives its storefront date-bound inventory and an itinerary component, and its merchant portal an occupancy calendar and date-window rate moves. The telecom example's storefront has account context, a plan matrix, and server-authored fee disclosures. Its portal shows plan mix, price moves that state the lines affected, and protected regulated fees.